The owner of a small bike shop heard from a friend that Claude now lets people type a login PIN somewhere other than the conversation. His friend works in Claude Cowork, while he runs his supplier orders through Claude in Chrome, and he wanted to know whether his setup was covered too.

It is one of the three covered. According to the Claude changelog entry of Dec 18, 2026, the secure form for PINs and API keys works with the built-in browser in Claude Cowork, with Claude in Chrome, and with the cloud browser. In any of them, he types the PIN into the secure form during a browser task instead of pasting it into the chat, and the browser fills it in on the page.

His plan matters as well. The feature was rolling out on Pro, Max, Ultra, and eligible Team and Enterprise plans.